`plan` and `auto` are two of the Claude Agent SDK's permission modes, the global controls over how Claude uses tools. `plan` is a planning mode in which Claude explores and plans. `auto` provides model-classified approvals: a model classifier reviews actions such as shell commands and network requests, and for each action it reviews, it either allows or blocks it.